No admin has to provision a workspace, add members, or issue keys before an organization's developers begin using Claude Code with their Claude Console accounts. The first sign-in causes Anthropic to create the workspace, and each sign-in by a new member adds that person and mints an API key for them individually. Creating a key there by hand from the Console isn't possible. All of this describes the Claude Code workspace on Claude Platform.